While writing firewall and routing rules for a new deployment, Hana, a platform engineer, needs to know which outside calls the team's Linear-to-Claude server will receive and what each one contains.

The bridge in the Linear × Claude Managed Agents quickstart (anthropics/claude-quickstarts) receives two webhooks, meaning HTTP POSTs sent by a service when an event happens. Linear calls `/linear-webhook` when the agent is @mentioned or assigned an issue, and that payload carries `agentSession.id`, `organizationId` and issue context. Anthropic calls `/managed-agents/webhook` when the agent's session goes idle, and that payload carries only the session ID.

The quickstart's setup guide stresses what is absent: neither payload includes a "callback URL", and neither includes the agent's output. Both are signals with IDs. Hana should expose the two routes and expect the bridge to fetch the agent's output from Anthropic separately.